A freight dispatcher types a question about a delayed truck and sees "please try again" whenever the short follow-up request fails, because the app surfaces every exception. Several of those failures are recoverable within the same turn. With message threads (beta `message-threads-2026-08-12`, Claude Messages API), a Python handler around the continue request to `claude-opus-5-6` sorts errors three ways:

```python
except anthropic.APIStatusError as e:
    code = error_code(e)  # reads error.details.error_code
    if code == "thread_unsupported_request" or (code == "thread_not_found" and replayed):
        threaded = False
    elif code not in ("thread_not_found", "thread_already_continued", "thread_continue_in_flight"):
        raise
```

`replayed` means the last reply came from resending the full transcript in a new thread. The first branch switches threading off, so the turn goes out without `thread`. Listed codes that miss the first branch fall through to a replay. Everything else is raised. The dispatcher gets an answer in both non-raising cases.